After a morning of experiments, Samir, a backend developer, has a half-working test catalog registered and a few plugins installed from it. He wants a clean slate and is about to uninstall each plugin separately and then hunt for the registration.

Claude Code does this in one step. His catalog is a plugin marketplace, a directory with a `.claude-plugin/marketplace.json` file listing plugins, and he can drop it from the shell:

```bash
claude plugin marketplace remove my-marketplace
```

The argument is the marketplace's name, `my-marketplace` in this example. The command removes the marketplace and also uninstalls its plugins, so Samir shouldn't expect any of them to remain installed afterward. From there he can start over: fix `marketplace.json`, run `claude plugin validate ./my-marketplace`, add the marketplace again, and install the plugins he wants to test.